**How should domains be written in a web_search domain list?**

*I've been pasting full URLs with `https://` into the domain list for web_search on a Managed Agents agent, and my code sends `[]` when there's nothing to filter. Is either a problem?*

Both are. An entry in `allowed_domains` or `blocked_domains` is a plain hostname such as `docs.example.com`, written without a scheme or a port. For web_search, an optional path suffix after the hostname is accepted. An empty list is rejected, so leave the field out when there is nothing to filter.

```json
{"name": "web_search", "blocked_domains": ["ads.example.com"]}
```

Each list holds at most 64 entries, and the two fields cannot be combined. These rules apply to the web_search entry in the `configs` array of `agent_toolset_20260401` on `POST /v1/agents` (Claude API, beta header `managed-agents-2026-04-01`).